**This is my first time trying the S&P Global funding-digest skill. What will it want from me before it starts, and will I have to repeat it all next week?**

Step 1 of the funding-digest skill, in the partner-built S&P Global plugin, establishes coverage and period. A new user is asked for at least one sector (for example "AI, Fintech, Biotech"), optionally some specific companies to supplement the sector coverage, and a time period. The period defaults to the last 7 days, and the skill has Claude calculate the exact `start_date` and `end_date` from it. For a returning user who has already defined sectors or companies to track, Claude is told to check conversation history and use that watchlist.